Claude Platform on AWS and Claude Models on Google Cloud (Anthropic managed) apply two content limits to every message read in the Safety Cases API, which is in beta. First, a message is readable only if it is listed in one of the organization's Safety Cases, the cases Anthropic sends for investigation. Second, a message sent with a user profile cannot be read this way at all. For that kind of message, a workspace that has a Case bucket holds the message's Transcript file, and the team uses it instead.